**`UnauthorizedException`, `AnthropicIoException` and their Java neighbors**

`UnauthorizedException` is the Anthropic Java SDK's class for an HTTP 401 from the Claude API, and `AnthropicIoException` is its class for a network failure. Both sit in `com.anthropic.errors.*` with the other exceptions. `BadRequestException` means 400, `PermissionDeniedException` means 403, `NotFoundException` means 404, `UnprocessableEntityException` means 422 and `RateLimitException` means 429. `InternalServerException` covers every status of 500 or above. The base class in Java is `AnthropicServiceException`.